**Treatment history, tissue and consent as conditions of entry**

Every participant must be able to understand and provide written informed consent, and must be willing and able to follow study procedures and follow-up; Claude writes these as two criteria. Where applicable, up to two more ask for tissue (archival or fresh biopsy, with processing requirements) or a biomarker result like HER2 status or PD-L1 expression. One or two address treatment history, either treatment-naive or specific earlier therapy required, plus a washout period (a gap after earlier therapy) if prior treatment is allowed. These counts come from the clinical-trial-protocol skill in Anthropic's GitHub repository anthropics/healthcare.